`resultSetMetaData.format` is a string field that can appear in a Snowflake SQL API v2 request body, but the `/api/v2/` endpoints ignore it. The response always reports `"jsonv2"`. For that reason the snowflake-api skill's reference in Anthropic's claude-tag-plugins repository advises, "Don't bother setting it." In a request the field looks like this:

```json
"resultSetMetaData": { "format": "jsonv2" }
```